A 24-hour delay in inventory updates disappeared, and stock could be checked across stores in real time, once a retail chain replaced its cron-based automation with AWS Lambda functions. The retailer, which is not named, made the conversion from self-hosted infrastructure using Claude Code. These outcomes are reported in a sample scenario for platform modernization in Anthropic's Code Modernization Playbook.